A bookkeeper for a garden center wants an image of monthly profit and loss. The winter months are below zero, the spring months are well above it, and she worries that the losses will be cut off or hard to tell from the gains.

For PNG or SVG output, the graphing skill in the claude-tag-data-viz plugin (GitHub repository anthropics/claude-tag-plugins) has Claude build figures with matplotlib, the Python plotting library. The skill notes that matplotlib handles negative values, and it asks for two further steps. Claude checks that the y limits, the bottom and top of the vertical axis, include the negative values. Claude also adds a zero line when bars go both ways. Her chart has bars pointing up and down, so it needs both the limit check and the zero line.